The Impact Assessment Document of the Optimization Function Selection skill, in Anthropic's bio-research plugin, closes with a comparative analysis and a list of action items. The comparison is a table with four rows: the user's project, Benchmark 1, Benchmark 2 and an Alternative. Each row gives the project's type, X-score and Y-score, plus notes. Three action items follow: a specific step to strengthen the X-axis score or argument, a specific step to strengthen the Y-axis score or argument, and communication alignment with key stakeholders.